**Q: Bad plugin release in our manually uploaded Claude marketplace. Can I roll back and delete just that version?**

You can roll back, but you can't delete a single version. On a Team or Enterprise plan, open the plugin's version history and select "Revert to this version" or "Make this the current version" to change which version members get. Neither action deletes anything, so the bad release stays in the history. Keep one consequence in mind for later: after you revert, members stay on that earlier version until you make another one current. Uploading a corrected ZIP won't move them forward on its own, so return to the version history afterward and make the new version current.